**Reading `retry-after` from a failed Claude API call in TypeScript**

*When a request fails I want to log the HTTP status and the server's suggested wait. Do I have to drop down to raw `fetch` for that?*

No, the thrown error carries both. The Anthropic TypeScript SDK throws a subclass of `Anthropic.APIError` for any 4xx or 5xx response, and also when it can't connect to the API. Its `status` and `headers` properties hold the response's status and headers:

```typescript
try {
  await client.messages.create({
    max_tokens: 1024,
    messages: [{ role: "user", content: "Hello, Claude" }],
    model: "claude-opus-5-6"
  });
} catch (err) {
  if (err instanceof Anthropic.APIError) {
    console.log(err.status, err.headers?.get("retry-after"));
  }
}
```

Keep the `?.` on `headers`. If no response arrived, as with a failed connection, `status` and `headers` are both `undefined`.